**Q: ProGuard doesn't seem to be picking up any rules for the Anthropic Java SDK in my build. Where are they supposed to come from?**

They come from the `anthropic-java-core` artifact, which is published with a configuration file containing keep rules. Those rules are why the SDK remains usable with ProGuard and R8 even though it uses reflection. The main `anthropic-java` artifact depends on `anthropic-java-core`, so a standard install includes it.

Both ProGuard and R8 should detect and use the published rules automatically. When that isn't happening in your setup, the fallback is to copy the keep rules manually from that configuration file into your own configuration.